**Shared Slack channel where Claude must stay off**

An administrator at a Claude Enterprise organization wants Claude silent in a Slack channel and considers deleting it through the beta Claude Tag API. If the channel is shared across an Enterprise Grid, deletion is the wrong move for that goal, and it may leave the channel's memory and other data behind too. The administrator should keep the channel in Claude Tag and limit Claude in it.